**Hangs and crashes in a parallel agent run**

A parallel run can be ruined by a worker that waits forever or by a worker that breaks. Anthropic's Python orchestration mode example, which fans work out to Claude API subagents, guards against each. Waiting is limited per request: no subagent call may exceed 600 seconds, which confines a lost connection to the worker that suffered it. Breakage is converted into text: the failed worker's result becomes an error string while the others carry on. The first guard is the `timeout` argument, fed by `REQUEST_TIMEOUT_SECONDS = 600`, and the second is the `except Exception` clause in `run_one`.